# How to check and replace the session viewer vendored in anthropics/anthropic-cli

This procedure concerns `viewer.html.gz`, found in `internal/sessions/web/viewer/` in the anthropics/anthropic-cli repository. When someone runs `ant beta:sessions connect --web`, the `ant` CLI (the Claude Platform's official command-line tool) serves this one file as its browser viewer.

**Before starting.** The viewer's source code is not in this repository. The file is a prebuilt copy of the Console session viewer, vendored (copied in as a finished product) as an opaque artifact, kept in gzipped form and embedded unchanged into the `ant` binary. An update therefore replaces the whole file with a newer build. Both commands below name `viewer.html.gz` without a directory, so run them from `internal/sessions/web/viewer/`.

**Step 1: identify the current build.** The viewer's HTML carries a meta tag named `session-viewer-build`, and that tag tells which build is vendored. Decompress the file to standard output and pick the tag out:

```sh
gunzip -c viewer.html.gz | grep -o '<meta name="session-viewer-build"[^>]*>'
```

**Step 2: write the newer build over the file.** Substitute the location of the newer `viewer.html` for `path/to/viewer.html`:

```sh
gzip -9 -n -c path/to/viewer.html > viewer.html.gz
```

Keep the flags as written, since `gzip -9 -n` is what keeps the output reproducible.

**Step 3: read the tag again.** Running the command from step 1 a second time shows the `session-viewer-build` tag of the file that is now in place.